**Q: Trellis plugin for Claude: that's a federal appellate case database, right?**

No, its focus is state trial courts. According to its Claude marketplace listing, the Trellis plugin gives Claude direct access to the largest state trial court dataset in the U.S. The listing names four kinds of material that this dataset includes: dockets, rulings, verdicts and filings. The description of the dataset as the largest is the listing's own claim. This emphasis matches the plugin's full name, "Trellis - Claude for Trial Court Litigators", which points to lawyers who practice at the trial level.